**Q: I assumed `ANTHROPIC_AUTH_TOKEN` and `ANTHROPIC_API_KEY` were two names for the same thing in Claude Code. Does it matter which one holds my gateway key?**

It matters, because Claude Code chooses the HTTP header from where the credential is set:

| Credential source | Header sent to the LLM gateway |
| :- | :- |
| `ANTHROPIC_AUTH_TOKEN` | `Authorization: Bearer` |
| `ANTHROPIC_API_KEY` | `x-api-key` |
| `apiKeyHelper` | Both headers |

`apiKeyHelper` is the option for credentials that rotate or come from a vault. If you put a valid key in the wrong variable, it arrives in a header that your gateway doesn't read, and the request fails with `401`.